Rewriting the prompt a third time did not help a solar installer's quoting agent. Its job is well worded: read the roof survey, look up panel prices, save a quote. It still wanders for a while and quits, because the survey file was never mounted.

In Claude Managed Agents, a clear ask is not enough. A session missing a tool, credential, data mount or context discovers the gap mid-run, then flails and gives up. The fix is to reconcile resources before creating the session:

- Every action in the task maps to a configured tool or MCP server (an external tool server).
- Every MCP server has a credential in a vault, attached through `vault_ids`.
- Every referenced file or host is mounted or reachable.

For the quoting job, that means a mounted survey, a reachable price source with its credential, and a tool that can write the quote.